A Python script that asks the Claude Admin API for organization members ten at a time can still print far more than ten of them. The reason is auto-paging: when one page runs out, the SDK's iterator requests the next. The number 10 describes each page, not the whole result. The method with this behavior is `users.list` under `client.beta.organization`, and the page-size argument is `limit`.

```python
members = client.beta.organization.users.list(limit=10)
for member in members:
    print(member.email)
```